A saved package mirror becomes a dependency for the Claude Science virtual machine, the environment on your own computer where Claude runs code. The mirror is your organization's source of Python and conda packages. If it can't be reached, package installs in the virtual machine fail. One example is working while disconnected from your organization's VPN.